**Q: We run most things on Cloudflare Workers. I figure the Managed Agents MCP server quickstart could be ported there without replacing its transport. Correct?**

Correct. The `managed-agents/mcp-server-typescript` quickstart in Anthropic's claude-quickstarts repository can run on Cloudflare Workers, because its HTTP transport class, `WebStandardStreamableHTTPServerTransport`, is fetch-native. The port takes two swaps:

- Replace `process.env` with `env`.
- Replace `Bun.serve` with `export default { fetch }`.

Workers is an alternative to the quickstart's `Dockerfile`, which targets Fly, Railway, Render and Cloud Run. In either case the result is the Streamable HTTP server that claude.ai reaches over the network.